**Q: I'm building an Electron app on the Zoom Meeting SDK. Is working with raw data a beginner-level feature I can just switch on?**

No. The Raw Data Pattern example page for the Electron Meeting SDK opens with the statement "Raw data flows are advanced and require hardening." That page belongs to the partner-built Zoom plugin in the anthropics/knowledge-work-plugins GitHub repository, a Claude plugin for planning, building, and debugging Zoom integrations. A raw data flow here means taking frames or samples from meeting streams and passing them along for processing. The plugin's guidance classes this work as advanced and says it needs hardening, so it should be planned as more than a simple toggle in your Electron app.